Priya teaches statistics at a community college and uses Claude Code on a Pro plan to tidy up the scripts that grade her problem sets. A colleague told her that the way a fresh session starts was about to change, and she wanted to know when, and whether her plan was included.

Anthropic's Claude changelog answers both questions. Starting August 14, new Claude Code sessions on Pro, Max, and Team plans run in auto mode, which makes auto mode the default mode in Claude Code for those three plans. Priya's Pro plan is among them. The change concerns new sessions, and the changelog illustrates it with a session launched by the command below, its mode line already reading `auto mode on`:

```
claude
```

That mode line is where Priya can look to see which mode a new session is in.